**Skipping new-user onboarding in Claude Desktop on 3P**

An admin may prefer that new users of Claude Desktop on third-party platforms (3P) face neither the question about their kind of work nor the guided setup task that presents the organization's plugins and connectors. One key removes both in version 20.10192.0 or later, with the side effect that new-feature announcements are hidden too. The guided setup remains available on demand to anyone who enters `/setup-claude` in the message box. The key is `disableFeatureDiscovery`, and the value to give it is `true`.